**My understanding is that Claude at Impel is strictly an engineering tool. Did it ever reach the rest of the company?**

It did. Anthropic's case study reports that Impel, an automotive AI company, now runs 400-plus Claude Enterprise seats across both knowledge work and engineering. The spread began when Impel's engineers shared what they had been building with Claude Code, and Chief of Staff Benjy Kest said the company realized those capabilities applied far beyond product development.

Data protection mattered in the decision. Kest said: "As a company trusted by thousands of automotive dealers, we needed powerful models without compromising company or customer data, and our InfoSec and Legal teams were particularly impressed with Anthropic." InfoSec here is Impel's information security team.